A Claude Science plugin is a package of skills, connectors, and commands that gets added to Claude as one unit. Who makes the plugins available depends on the plan. On a Pro, Max, or Ultra plan, the user chooses which sets of Claude Science plugins to add. On Team and Enterprise plans, an Owner turns on Claude Science.